A job that consumes 4 million input tokens and generates 2 million output tokens would cost $20 plus $50, or $70, at rates of $5 per million in and $25 per million out. With a 50% discount on both input and output, the total drops to $35. The rates are the base prices of Claude Opus 5, and the discount comes from using the Batch API.